**Extra headers in a recording serve no purpose**

Storing additional HTTP headers beside a recorded Claude API request adds nothing to a preserved-thinking replay, which tests whether a model like Claude Mythos 5.2 keeps its earlier reasoning. The replay tool looks only at the body and at `anthropic-beta`, and it warns upon finding a credential in the recording. Its own authentication comes from `ANTHROPIC_API_KEY` or `ANTHROPIC_AUTH_TOKEN`. That tool is `drop_block_probe.py`, usable against the first-party API but not with Amazon Bedrock or Google Cloud Vertex AI captures.